**Q: We'd like to hand Claude Mythos 5 a large codebase plus some screenshots. How much can go in, how much can come back, and can it draw us a picture in return?**

Claude Mythos 5 has a context window of 1M tokens, so check your material against that figure. Screenshots are fine, since the model takes both text and images as input. What it returns is text, so expect a written answer and no generated image. A response can run up to 128K tokens, which is the maximum output on the synchronous Messages API. These limits match Claude Fable 5, and using Claude Mythos 5 requires that your organization be verified through an Anthropic verification program.